`request-id` is not the header to read when a call reaches Claude through an official OpenAI SDK. In Anthropic's OpenAI SDK compatibility layer, the Claude API request ID is carried by `x-request-id`, which replaces `request-id` and is fully supported. The header name comes from OpenAI's set, while its value identifies the Claude API request. Code that inspects response headers from the compatibility layer should therefore look up `x-request-id`.